**Questions and Answers on the Tool List of the Sumo Logic Plugin for Claude**

*How many tools does the plugin list?*
The Sumo Logic plugin in the Claude marketplace lists 20 tools, the named operations that it makes available to Claude.

*How are they organized?*
Nineteen are grouped by prefix. There are five under `insights`, four under `dashboards`, four under `rules`, three under `discovery`, two under `alerts` and one under `log-search`. The remaining tool is `x_amz_bedrock_agentcore_search`, which has none of those six prefixes.

*What are the discovery tools for?*
They reveal parts of a Sumo Logic environment so that targeted queries can be built. `discovery___listPartitions` covers partitions, `discovery___listCustomFields` covers custom fields, and `discovery___listExtractionRules` covers field extraction rules. All three are listing operations.

*Which tools work on dashboards?*
The Dashboards capability has four operations and one tool for each. A new dashboard is made with `dashboards___createDashboard`, an existing one is retrieved with `dashboards___getDashboard`, the available dashboards are listed with `dashboards___listDashboards`, and changes are applied with `dashboards___updateDashboard`.

*Does every prefix match a capability heading in the listing?*
It does not. The listing describes four capabilities, Log Search, Cloud SIEM, Alerts and Dashboards, but uses six prefixes. Discovering partitions, custom fields and field extraction rules is described under Log Search, and both insights and detection rules are described under Cloud SIEM.